**Q: Can I skip testing and just cite "stronger model, lower effort, lower cost" in my Claude migration proposal?**

Cite it as a hypothesis, not as a result. The pattern has a defined scope: it was measured at list prices, on tasks of ordinary size, and it depends on the benchmark. Your app's workload may behave differently. That is why the recommended search, a staircase walk across Claude model tiers and effort levels, does not assume the pattern. The walk steps through cells of the model × effort grid, scoring and pricing each on your app's own eval, so the pattern gets verified or refuted for your case. A sound proposal says that a stronger tier at low effort is a likely winner and that the walk will check it.